A game studio has an assistant whose system prompt makes it speak as a pirate quartermaster. A designer asks for one test run on `claude-opus-5-6` with no persona prompt at all, keeping the same tools. The developer doesn't want to build a second assistant for a single experiment.

In Claude Managed Agents, the stored assistant is an agent and each run is a session. The `agent_with_overrides` form changes the configuration for one session only. This Python SDK call swaps the model and clears the system prompt:

```python
session = client.beta.sessions.create(
    agent={
        "type": "agent_with_overrides",
        "id": agent.id,
        "model": "claude-opus-5-6",   # replace the agent's model for this session
        "system": None,               # clear the system prompt for this session
    },
    environment_id=environment_id,
)
```

Python's `None` stands for `null`, which clears `system`. Since `tools` is left out, the session inherits it from the agent, and the omitted `version` selects the latest version.